**Message patterns as the building blocks of MCP**

Message patterns are what all core features of the Model Context Protocol (MCP) are built from, according to specification revision 2026-07-28. A pattern is a way of composing JSON-RPC requests, responses, and notifications into an interaction between client and server. The set can grow: a protocol revision that adds a pattern defines it on the specification's message patterns overview page.